**Where does `max_uses` go on a Managed Agents web search config? I use it on the Messages API and assumed it carries over.**

It has no place there. The Claude Managed Agents (beta) agent toolset doesn't offer `max_uses`, `citations`, or `cache_control` for its web tools, which is one way it differs from the Messages API server tools. Leave all three out when you move a configuration across.

Besides `enabled` and `permission_policy`, the web tool entries on the toolset accept these settings:

* `allowed_domains` or `blocked_domains`, on both `web_search` and `web_fetch`, to control reachable hosts
* `max_content_tokens`, on `web_fetch`, to cap the fetched page content included in the context
* `user_location`, on `web_search`, to localize results